Start and stop events for Zoom Realtime Media Streams (RTMS) are added through an app's event subscription. Meetings use `meeting.rtms_started` and `meeting.rtms_stopped`; an app that also handles webinars adds `webinar.rtms_started` and `webinar.rtms_stopped`. The setting that comes first is Enable Event Subscription, located under Features → Access. According to the Zoom plugin for Claude's RTMS quickstart, the app itself is created at marketplace.zoom.us through Develop → Build App, selecting General App → User-Managed.